**Response file is written for our last open Safety Case. Safe to detach the workspace's bucket right now?**

Not yet. Wait until the Safety Case closes. In Enterprise Frontier Safeguards (beta), the order before changing or removing a workspace's safety data bucket or Case bucket is to respond to its open Safety Cases and then wait for them to close. If the bucket changes or goes away first, Anthropic might not read your response file.

Anthropic checks `review-responses/` on a schedule, so allow a day. After it reads a valid response, it rewrites the Safety Case file in `review-cases/` with `status.type` set to `closed`. A `status.reason.type` of `responded` confirms that Anthropic received your response.